One capability per case is the eval design that Claude Platform's eval health checklist recommends when diagnosis matters. It contrasts with bundled cases, which require retrieval, reasoning and formatting together and score 0 as soon as any one of the three breaks. Bundled cases are fine for producing a headline number. They get flagged when the user wants to know why the compared models, prompts or configurations differ, since the zero does not reveal which capability failed.